List Compliance Groups (`GET /v1/compliance/groups`) in the Claude API can be called with curl, using a compliance API key as a Bearer token. In the example request, the key is read from the environment variable `ANTHROPIC_COMPLIANCE_API_KEY` and placed in the `Authorization` header, and the `anthropic-version` header is set to `2026-10-21`.

```bash
curl https://api.anthropic.com/v1/compliance/groups \
    -H 'anthropic-version: 2026-10-21' \
    -H "Authorization: Bearer $ANTHROPIC_COMPLIANCE_API_KEY"
```